**The `coordinate` field of `BetaComputerMouseMoveInput`**

`coordinate` is the field of `BetaComputerMouseMoveInput`, the input of the computer toolset's `mouse_move` action in the Claude API's beta Messages reference. It is an array of numbers with `minItems` 2 and `maxItems` 2, so it holds exactly two values. They are ordered (x, y): x counts pixels from the left edge, and y counts pixels from the top edge. The example input points 200 pixels from the left edge and 150 pixels from the top edge.

```json
{ "coordinate": [200, 150] }
```